**I'm trimming tokens everywhere I can. Any harm in cutting my timeout message down to `Error: navigation failed`?**

Yes, that cut removes the useful part. With the browser use tool (`browser_toolset_20260801`) on the Claude API, the text of an `is_error: true` result goes to the model. On the models that support the toolset, such as `claude-opus-5-5`, Claude reads that text and adapts to it. A bare `Error: navigation failed` leaves it with nothing to act on.

Keep the specifics of the failure in the message:

```text
Error: Navigation to https://example.com/status timed out after 30 seconds. The page may be unavailable.
```

That version names the URL, the kind of failure, how long your executor waited, and a likely cause.